**My notes say tool search input is capped at 200 characters and lives in `pattern`. Is that true for the natural language version too?**

Your notes describe only the regex variant. The Claude API's natural language tool search is the BM25 variant, and it has its own field and its own ceiling: Claude 4.5 and later models put their search text in `query`, which may run to 500 characters. You enable it with this entry in the `tools` array:

```json
{
  "type": "tool_search_tool_bm25_20251119",
  "name": "tool_search_tool_bm25"
}
```

So if your logging code reads the `input` of the `server_tool_use` block (the block that records Claude's search call), have it look for `query` when BM25 is in use and `pattern` when `tool_search_tool_regex_20251119` is.